**How to set up the Employment Legal plugin and keep it current**

Employment Legal, a plugin listed in the Claude marketplace, has one skill for initial setup, another for adjusting its settings afterward, and a third for changes to the handbook.

**Step 1: Run `cold-start-interview`.** This skill is the setup step. Have the handbook and termination memos ready, because the skill learns the jurisdictional footprint and the escalation rules from them. It asks which states and countries have employees, and it reads seed documents.

**Step 2: Use `customize` for single adjustments.** The `customize` skill provides guided customization of the employment practice profile, which holds settings such as jurisdictional footprint, risk posture and escalation contacts. It lets a user alter one thing without going through the whole cold-start interview again. If an escalation contact is replaced, for example, that one item can be changed through `customize`.

**Step 3: Send handbook edits through `handbook-updates`.** This skill diffs a proposed change against the current version of the handbook, meaning that it compares the two texts. It then flags ripple effects and any impact on state supplements, the additions that the plugin drafts where the law differs. The listing says to use the skill when a user says things like "update the handbook", "add this to the handbook" or "handbook change".

Steps 2 and 3 work on different objects. A change to the practice profile belongs to `customize`, while a proposed change to handbook text belongs to `handbook-updates`.